A product manager started a cloud session in Claude Code on the web to update some help text. Claude's draft ignored the team's style rules, which live in a `CLAUDE.md` instruction file, and she couldn't tell whether the session had picked that file up at all.

The `/memory` command answers that. Claude Code 2.1.348, released December 15, 2026, added `/memory` to some cloud sessions in Claude Code on the web, where it shows the `CLAUDE.md` files that the session loaded.

```
/memory
```

She types it in the session and looks for her team's file in the result. If the file is absent, the session did not load it. The command was added to some cloud sessions rather than all of them, so a given session may not offer it.